Checking an eval of her research-paper summarizer means keeping two windows open: Claude's summary in one, a folder of papers in the other. The developer would rather see each paper at the top of its conversation.

The claude-api skill's eval format handles this with an attachment entry on the case's `results.jsonl` row. The entry is an object with a `kind`, such as `pdf` or `html`, and a `ref`, which is a path relative to the flow root (the `.claude/hillclimb/<flow>/` directory). An `alt` description can be added.

```json
"attachments": [{"kind":"pdf","ref":"baseline/inputs/case_3.pdf","alt":"source doc"}]
```

The full viewer, built by `build-report.mjs`, renders an input attachment like this one above the first user turn. That builder is usually absent from the extracted skill. The lite report, which is always available, shows no artifacts, so there she opens the `ref` path herself.